`/v1/messages`, `/v1/chat/completions`, `/v1/messages/count_tokens` and the Models endpoints make up the complete list of Claude API endpoints that accept a linked customer's OAuth access token in Linked billing (beta). Any request outside that list goes out as your operator service account. So does any request that you pay for yourself. Requests using billable code execution fall in this group too, because they can't bill a customer.